**Q: Ramp lets you approve bills. My understanding is that Claude won't touch any of that while organizing my taxes. Correct?**

Correct. Ramp can approve bills and mark them ready to sync, but the tax-season-organizer skill in Anthropic's Small Business plugin uses Ramp read-only. The skill's connector query guide says so directly: "Nothing in this skill writes."

What the skill does with Ramp is read. Ramp holds card transactions with GL and category coding, vendor bills with their approval history, vendor records and reimbursements. The skill uses card spend by category for the quarterly estimate, and vendor and bill records as a cross-check on the year-end payee list.